**Q: Beginner question: what kinds of tasks actually benefit from Claude's thinking feature?**

Ask whether the answer has to be reached through steps. If it does, thinking, the work that Claude does before it answers, helps the most. Math, coding, analysis, and agent work all fall in that group. At the other end are tasks such as a lookup or a short label, for example tagging a support ticket as "billing" or "bug". Those gain little from thinking, and Claude thinks little about them. One limit applies in both groups: thinking doesn't give Claude facts that it lacks.